**Briefing: the OnChainDiligence connector in the Claude marketplace**

**What it is.** OnChainDiligence is listed in the Claude marketplace on claude.com and can be reached through an "Add to Claude" option. Its listing calls it "independent evidence and reconciliation infrastructure for autonomous-agent payments." The one-line summary there reads: "Inspect autonomous payments before execution and independently verify evidence afterward."

**How it is exposed.** OnChainDiligence has a public MCP connector, a connector that makes tools available over the Model Context Protocol. It offers exactly three tools:

- `get_receipt` retrieves a public signed OCD receipt.
- `inspect_payment` inspects a payment proposal.
- `verify_receipt` verifies a receipt proof.

**Access level.** The three tools are read-only.

**How the tools match the summary.** A proposal is a payment that has not yet been executed, so `inspect_payment` serves the first half of the summary. The two receipt tools serve the second half. One fetches the signed receipt, and the other checks the proof.

**How it treats information from providers.** According to the listing, OnChainDiligence keeps two kinds of information explicitly separated. One kind is provider claims, which are an external provider's own account of what happened. The other kind is independently observed evidence. Someone reviewing an agent's payment with OnChainDiligence deals with these as two categories rather than one combined record.